**Q: Zoom Scribe batch endpoints and operation IDs?**

The Scribe API reference in the Zoom plugin (in Anthropic's knowledge-work-plugins repository) lists five batch endpoints for Zoom AI Services Scribe:

| Method | Endpoint | Purpose | Operation ID |
|---|---|---|---|
| POST | `/aiservices/scribe/jobs` | Submit a job | `submitBatchAsr` |
| GET | `/aiservices/scribe/jobs` | List jobs | `listBatchJobs` |
| GET | `/aiservices/scribe/jobs/{jobId}` | Get job status | `getBatchJobStatus` |
| DELETE | `/aiservices/scribe/jobs/{jobId}` | Cancel a job | `cancelBatchJob` |
| GET | `/aiservices/scribe/jobs/{jobId}/files` | List a job's files | `listBatchJobFiles` |

Two paths are shared between operations and differ only by method. On `/aiservices/scribe/jobs`, POST submits and GET lists. On `/aiservices/scribe/jobs/{jobId}`, GET checks status and DELETE cancels the job.